`"thread": {"type": "continue", ...}` requests on the Claude API (message threads, beta) are not compared with the stored conversation. The API takes the `messages` you send without checking whether it already has them. A message included a second time can therefore show up twice in the rebuilt conversation, or the request can return an error. It is up to your code to track what the thread holds and to send only what was added since the previous response.